**When people say Claude Tag "triages" an escalation, what does it actually do with it?**

Claude Tag does three concrete things with each escalation posted in your support channel, provided your ticketing tool is connected and triage is its standing responsibility. It matches the escalation to earlier tickets, it tags the team that owns the issue, and it drafts a first response. That draft is meant for a support agent to send, because Claude Tag writes the customer reply but leaves the sending to a person. With proactive replies on for the channel, all of this happens without anyone tagging Claude.